Last week Marisol, an executive assistant, had Claude Code searching her director's meetings without trouble. This morning the same request is turned away, even though her credentials are still set.

Her error is `Invalid access token` (`-32001`) from the Zoom MCP server, the endpoint through which the partner-built Zoom plugin for Claude calls Zoom tools. The plugin's troubleshooting guide gives three possible causes: the access token expired, it was revoked, or it lacks the exact MCP scopes needed for the tool that was called. A scope is a specific permission that the token carries.

The fix has four steps. Marisol refreshes the token, updates `ZOOM_MCP_ACCESS_TOKEN` with the new value, restarts Claude Code, and verifies the MCP-specific granular scopes. For a call to `search_meetings`, for example, the server requires `meeting:read:search`.